A twelve-person game studio has no device management tooling. Its technical director has built an HTTPS service that returns each person's Claude Desktop settings, known as a bootstrap server, but she can't push a profile to anyone's laptop.

Without MDM (mobile device management), she gives each user a small JSON file containing the bootstrap keys: `bootstrapUrl`, plus `bootstrapOidc` if the studio uses a separate identity provider.

```json
{
  "bootstrapUrl": "https://YOUR_BOOTSTRAP_HOST"
}
```

Each person loads the file in Claude Desktop from **Developer → Configure Third-Party Inference… → Import configuration**.

This route has a limit: a user can change or remove imported keys. Importing the file alone doesn't keep a device on the bootstrap server's configuration.